**A breaking change for mods that watch `/compact` output**

A Claude Code mod that looks for the text printed by `/compact` on door `command` breaks as of release 2.1.333. The reason is a change of route. That output still arrives at `session.append`, but the door, meaning the name of the way it comes in, is different. From 2.1.333 onward, what `/compact` prints comes through door `compaction`, so that is the door on which it is found.